**Is the AI-native SDLC playbook a beginner course for developers who want to learn Claude Code?**

No, it is aimed at a different audience. The Claude Academy course "The AI-native SDLC playbook" is for engineering, platform, and security leads. Two conditions describe their situation: the organization already uses Claude Code, and its approval gates, reviews, and handoffs still run at human speed. To run the plays, you should already be comfortable working in Claude Code day to day. The focus is on bringing Claude into each stage of the software development lifecycle (SDLC) so that reviews and approvals keep up with AI-written code.